**A role failure that the webhook might never report**

No event and an unchanged health flag don't prove that every kind of object is reaching a customer-owned storage bucket. Anthropic's daily check can pass in spite of one kind of failure, and then Claude API organization webhooks (beta) might send neither `external_storage.failed` nor `external_storage.recovered`, while `status.healthy` might keep its value. Catching it takes your own look inside the bucket for the expected objects. The failure in question is one limited to the IAM roles for Transcripts and Safety Cases.